**What are the basic building blocks of a Claude structured outputs schema?**

*I'm writing my first schema to get JSON back from Claude. Which ordinary JSON Schema pieces can I count on, and is there a common beginner mistake?*

Every basic type is available: object, array, string, integer, number, boolean and null. You can put `default` on any supported type, list fields in `required`, restrict strings with `pattern`, and reuse definitions through `$ref`, `$defs` and `definitions`.

The rule to watch is `additionalProperties`. Objects must set it to `false`, and the Claude API answers any other value with a 400 error.

```json
{
  "type": "object",
  "properties": {
    "title": { "type": "string" },
    "pages": { "type": "integer" }
  },
  "required": ["title", "pages"],
  "additionalProperties": false
}
```

Some rules differ on Claude 5.5 and earlier models.